The timing of per-message effort on the Claude API (beta `mid-conversation-output-config-2026-07-01`) depends on what precedes the change. The change itself is a `role: "system"` message with `content: []` and an `output_config`, and it applies to later turns. Placed after a turn that consists only of `tool_result` blocks, it waits for the next user turn with new input.

```json
{"role": "user", "content": [{"type": "tool_result", ...}]},
{"role": "system", "content": [], "output_config": {"effort": ...}}  // waits for new user input
```